**Questions and answers about making Spotify audio episodes with a Claude plugin**

*Which plugin in the Claude marketplace makes audio episodes for Spotify?*
The plugin is called Save to Spotify. It appears in the plugin marketplace on claude.com, where its listing says that it creates polished audio episodes and saves them to Spotify.

*Where does the voice in an episode come from?*
According to the listing, Save to Spotify narrates episodes with TTS. The abbreviation stands for text-to-speech, meaning that written text is converted into synthesized speech.

*Does an episode consist of narration alone?*
No. The listing names three ingredients: TTS narration, rich timelines and cover images. The cover image is the artwork that goes with the episode.

*How does an episode reach Spotify?*
Save to Spotify sends it there through the save-to-spotify CLI. CLI means command-line interface, a tool driven by text commands, and this one is the route by which the plugin saves its episodes to Spotify.

*Can the plugin's source be inspected?*
The marketplace entry has a "Plugin source" field with a "View source" link.

*How many installs did the listing show?*
The Save to Spotify entry at https://claude.com/marketplace/plugins/save-to-spotify showed 602 installs at the time it was recorded.